A Claude design system can be created directly from a chat. Ask Claude to build one, drawing on connected apps, uploaded files, Figma files, decks, logos, and fonts. The chat route works best for brand design systems, meaning those made up of fonts, colors, and guidelines. Design systems are in beta on Pro, Max, Team, and Enterprise plans; on Enterprise, an owner must first turn on Design systems in Organization settings > Artifacts.